**Case walk-through: tracing an SSO change in the Compliance API Activity Feed**

Two analysts compare exports after an SSO change. One covers the parent organization; the other covers Research, a linked organization beneath it. Both find an `org_sso_toggled` entry, but the `id` values differ, and they suspect two separate changes.

A different `id` doesn't show that. The Activity Feed records some setting changes once for the parent organization, then adds a copy for each linked organization affected. Every copy gets a fresh `id`, and its `organization_id` identifies the organization that received it. `org_sso_toggled` is one of four security setting types handled this way, with `org_domain_sso_enforcement_updated`, `org_connector_domain_guard_updated` and `org_compliance_api_settings_updated`. All four go to every organization the setting applies to. One exception is worth checking: had the change been made from Research's own settings page, Research would hold the original rather than a copy.

The first analyst tries to view Research's copy by adding `organization_ids[]` to a request made with the parent organization key. It doesn't appear, because that key never returns copies, filtered or not. Copies come from a key restricted to Research; the parent key reads originals when the filter is left out.

A related ticket says several people on a newly verified domain can't sign in. The domain was verified so the feed would record account-level activities (those tied to a member's account) for it. Since the parent organization requires SSO, the domain now requires it for the same products. That applies to every address on the domain, member or not, and people not set up in the identity provider cannot sign in.